**PDF pricing on the Claude API**

PDF support in the Claude API uses standard API pricing and adds no PDF fees. What a document costs follows from its tokens, which come from the text extracted from its pages and from the image of each page. To budget for a PDF request, estimate those tokens and apply the standard API prices without adding any surcharge for the file format.